**Q: When Claude tells me a button sits at (412, 230) in my screenshot, which corner is it counting from, and pixels of what exactly?**

It counts from the top left corner, in pixels of the image Claude actually processed. That processed image is your upload after any resize the Claude API applied, and this holds for bounding boxes, click points and UI element positions alike.

Two cases follow. If your screenshot was within the model's image limits (a maximum long edge and a maximum number of visual tokens), it was not resized, and (412, 230) is the same spot in your file. If it was larger, Claude downscaled it first, so (412, 230) refers to the smaller copy and has to be converted back before you draw or click on the original.